**Q: My help guide tells members to look for a connection called "Gateway" in Claude Desktop, but some of them see "Claude for Government". Are they connected to the wrong thing?**

No, it is the same connection under a new name. Claude for Government release 2026.11.10.1 changed the name that Claude Desktop shows for its connection from "Gateway" to "Claude for Government". The new name applies on Claude Desktop 2.2553.0 or later. Update your guide so that members on 2.2553.0 or later look for "Claude for Government", and mention that "Gateway" was the earlier name.